A data engineer sends a migration task to a background session in Claude Code before lunch. She wants one ping when the work is over, whether it succeeded or broke, so she can look at the result right away.

Claude Code hooks are shell commands that run at lifecycle events, and the `Notification` event offers the matcher `agent_completed` for this case. It fires when a background session finishes or fails. One condition applies: it fires only while agent view is open, so closing agent view means no ping.

Her macOS configuration goes in `~/.claude/settings.json`:

```json
{
  "hooks": {
    "Notification": [
      {
        "matcher": "agent_completed",
        "hooks": [{ "type": "command", "command": "osascript -e 'display notification \"Background session ended\" with title \"Claude Code\"'" }]
      }
    ]
  }
}
```

Because the same matcher covers both finishing and failing, her message says the session ended rather than that it succeeded. `osascript` fails silently unless Script Editor has notification permission.